**Q: Tunnel IDs in the Claude API: what's the format, and which field holds it?**

Look at the `id` field of the `BetaTunnel` object, which is the object the Tunnels API returns for an MCP tunnel, for example from `POST /v1/tunnels`. The `id` is a string that uniquely identifies the tunnel, and it is prefixed with `tnl_`.

Two other fields can look like identifiers but serve different purposes. The `domain` field is the Anthropic-assigned hostname used for routing MCP server URLs, and `display_name` is an optional human-readable name that can be null. The Tunnels API is in research preview and requires the `anthropic-beta: mcp-tunnels-2026-06-22` header.